The dashboard of a podcast show-notes service displays a single grey "stopped" badge whenever its agent pauses. Producers cannot tell whether the notes are ready, something broke or the agent needs an answer.

On Claude Managed Agents (the beta `client.beta.sessions` API in the TypeScript SDK), each `session.status_idle` event gives the reason in `event.stop_reason.type`. The four values map onto four badges:

- `end_turn` is normal completion.
- `requires_action` means that the agent is waiting on a client-side event, such as a tool confirmation or a custom tool result.
- `retries_exhausted` is a terminal failure; `sessions.retrieve()` shows the error state.
- `budget_reached` means that the session hit its spend cap and paused, and only changing or removing its `budget` resumes it.

The dashboard can show "ready" for `end_turn`. Its stream loop continues on `requires_action` and breaks on the others, unless it intends to change or remove the budget.